`apple_watch_login_succeeded` is an activity type in the Claude API's compliance feed, represented by the `AppleWatchLoginSucceeded` object. It records that a user's Apple Watch was signed in to Claude through the Claude app on their iPhone. Besides `type` and `actor`, the record has the optional fields `id`, `created_at`, `organization_id` and `organization_uuid`. The type can be used as a filter when listing activities:

```
GET /v1/compliance/activities?activity_types[]=apple_watch_login_succeeded
```